**Why every host matters in an MCP tunnel correction on Docker Compose**

Fixing only the first host can leave calls failing on a Claude Enterprise MCP tunnel that runs on Docker Compose with a server certificate you supplied. Any host added from the first one still accepts calls while its domain or ID is wrong, and those calls fail. The remedy is to edit `.env` on every added host that holds the bad value and, where the ID changes, to store a connect token for the correct tunnel on that host too. On research preview tunnels, this applies from release 3.0.0.